**What permissions should the federation rule have before I run MCP tunnel setup on Claude Platform? I'd like to get it right on the first attempt.**

Two things need to be in place. The rule's scope must include `workspace:manage_tunnels`, and the rule's service account must be a member of the workspace that holds the tunnel.

The setup component, which is a Job on Helm and the `setup` service on Docker Compose, reaches the Tunnels API by exchanging an OIDC JWT through that federation rule. The exchange itself can succeed with either requirement missing, and the Tunnels API then answers `403`. If you see that status, set the scope and add the service account to the workspace. MCP tunnels are in research preview on Claude Platform.